**The final prompt in a RAG pipeline**

Building the final prompt is the last step of a retrieval-augmented generation (RAG) pipeline. It combines the user's question and the most relevant text chunk into one prompt for Claude. One layout opens with an instruction, wraps the question in `<user_question>` tags, and wraps the retrieved chunk in `<report>` tags:

```
Answer the user's question about the financial document.

<user_question>
How many bugs did engineers fix this year?
</user_question>

<report>
## Section 2: Software Engineering
This division dedicated significant effort to studying various infection vectors in our distributed systems
</report>
```